A support lead pastes a vendor's status-page link into Chat in Claude Desktop on third-party (3P) and asks for a summary. Claude can't retrieve the page. The link opens fine in her browser, so she files a ticket with the administrator.

The capability involved is web fetch, and the setting to check is `allowedEgressHosts`. In Chat, web fetch runs in the app on the device, never inside a sandbox, and every fetch is checked against that allowlist. With no allowlist configured, fetch is disabled altogether. The administrator fixes the ticket by configuring `allowedEgressHosts` so that it allows the vendor's host.

One setup works differently. If the organization routes Web Fetch through its own MCP server, that server does the fetching instead of the app, and the allowlist doesn't apply. In that case, editing `allowedEgressHosts` won't change the result.